Graduate student Chen Wei plans to read through a large number of Reddit threads for a thesis chapter on online hobby groups. He worries that the work will stall because of a rate limit, a cap on how many requests can be made in a given time.

The Claude marketplace listing for Reddit MCP Buddy, a plugin that brings Reddit to Claude Desktop, addresses this point. It calls the plugin "Rate Limit Optimized" and gives the figure as "Up to 100 requests/minute with authentication."

Two qualifiers matter for his planning. The number is a ceiling, since the listing says "up to" 100 requests per minute. It also applies with authentication. The plugin works in anonymous mode without API keys, but the 100-per-minute figure is tied to authenticated use, so Chen Wei should not assume it for anonymous mode.